**Before you swap the model on a Managed Agents agent: a checklist**

Scenario: a test-writing agent in Claude Managed Agents has an effort level of `high` and an inference geo pin of `"us"`, both stored in its `model` object. You want to move it from its current model to `claude-opus-5-6`.

☐ **Confirm that this is an update.** The persona and purpose stay the same and the agent would keep its `name`, so `POST /v1/agents/{id}` is the right call. A different persona or purpose would call for a new agent.

☐ **State `effort` explicitly.** A stored effort level outlives an update that omits it only when the model `id` is unchanged. Here the `id` changes, so leaving `effort` out would reset it to the default of `claude-opus-5-6`.

☐ **Repeat `inference_geo`.** `effort` is the only field in the object with that carry-over rule. Everything else is replaced with the object you supply, whether or not the `id` changes, so a `model` without `inference_geo` clears the pin on the geography that serves the agent's model requests.

This body would lose both settings:

```json
{"model": {"id": "claude-opus-5-6"}}
```

This one keeps them:

```json
{"model": {"id": "claude-opus-5-6", "effort": "high", "inference_geo": "us"}}
```

☐ **Leave running sessions alone.** Versioning allows safe iteration: the update does not break sessions already running on the old version.

☐ **Note the version you are leaving.** If it is 3, then `{type: "agent", id, version: 3}` at session creation reproduces that known-good configuration. The same reference is your rollback path, since new sessions can be pinned back to the prior version while you debug a regression.